# Worked example: shrinking Claude Enterprise instead of closing it

A company moves most staff from Claude Enterprise to Claude Desktop on 3P, with the desktop app sending inference through Amazon Bedrock and settings delivered by the Enterprise Admin Console. Two groups cannot move. Several executives work from the Claude mobile apps, which Claude Desktop on 3P does not have. A research team works under an access program that the cloud provider doesn't support yet.

**Seats.** The company keeps Claude Enterprise seats for both groups and reduces the size of the organization rather than closing it.

**Access program questions.** Applications and linked cloud accounts go through the Verification Portal. For limited-availability models and grants, the admin talks to the Anthropic account team.

**Sign-in.** The admin turns on **Require this organization in Claude Desktop**, so members of both organizations must switch. Because that setting doesn't enforce sign-in, the admin also edits `forceLoginOrgUUID`, the managed-profile key that limits which organizations users can sign in to in Claude Desktop. After the last wave has moved, the Claude Enterprise organization's ID is removed for everyone except users who keep Claude Enterprise.

**Claude Code CLI.** The company retires its server-managed settings and narrows `allowedProviders` to the new provider. Computers where users stay signed in to claude.ai in Claude Desktop are the exception and are left out of that change.

**A bug report.** A developer hits a CLI problem on Bedrock and runs `/feedback`. On a cloud provider, the command writes a local archive, and nothing leaves the computer until the developer sends that file to the Anthropic account team.